**Claude found some real statistical problems in a paper I'm reviewing, and I dread writing them up because my comments tend to sound harsh. Can it help with tone?**

Yes. In the same Claude.ai conversation, ask Claude to turn the statistical or methodological issues it found into reviewer comments. Claude can frame them constructively, so the authors understand what needs fixing without getting defensive, and it can help balance specificity with encouragement. A follow-up prompt such as this one does it:

```
Turn these statistical problems into helpful reviewer comments that are
clear about what needs correcting but encouraging about how to fix it.
```